**Creating, reading, changing and removing room templates**

Adding a room template through the Zoom Conference Room Connector API is done with `POST /crc/room_templates` (`CreateaRoomTemplate`), and seeing the existing ones is done with `GET /crc/room_templates` (`ListRoomTemplates`). For one template, the path is `/crc/room_templates/{templateId}`: DELETE removes it as `Deletearoomtemplate`, PATCH updates it as `UpdateaRoomTemplate`, and GET returns it as `GetaRoomTemplate`. The Zoom plugin for Claude files these five operations in its `crc.md` reference under the tag Room Template.